Quoting can go ahead in Claude for Manufacturing even when the person answering setup questions does not know the real labor or burden rate. An assumed figure, such as a 140% burden rate, goes into the rates file alongside its assumption, and `quote-build` uses it while marking each affected line "placeholder rate — not confirmed". On the gaps list the item appears by name, without the number. Supplying the real figure later turns the rate into a confirmed one and removes the marker. Until then its state is placeholder.